**Q: Which tools come with the Jedify plugin for Claude?**

Jedify's page in the Claude marketplace lists 16 tools. Jedify is described there as a governed context layer over an organization's data and knowledge, for users and their AI agents. The tool names, in alphabetical order, are:

- `ask_a_research_question`
- `ask_a_single_question`
- `ask_an_agent`
- `ask_questions`
- `check_question_status`
- `contextualize`
- `create_share_link`
- `data_collection_strategy`
- `get_questions_data`
- `get_semantic_layer_entities`
- `list_agents`
- `logout`
- `run_sql_query`
- `search_semantic_layer`
- `stop_question`
- `wait_for_completion`

Four of the 16 names begin with `ask_`: `ask_a_research_question`, `ask_a_single_question`, `ask_an_agent` and `ask_questions`. Two names refer to the semantic layer, `get_semantic_layer_entities` and `search_semantic_layer`, and one refers to SQL, `run_sql_query`.